A museum's exhibitions team has a curator, an intern and an AI agent that drafts wall labels. The curator, Amara, has built up notes and reference documents with her own assistant, and she wants the intern and the label-writing agent to benefit from the relevant parts without handing over the whole pile.

Meko, a Claude marketplace plugin that stores shared context for teams of AI agents and humans, lets users share two kinds of material: agent memory and knowledge base documents. The sharing is selective, so Amara does not have to pass along everything she has stored. The teammates on the receiving end can be agents or humans, which covers both the intern and the label-drafting agent. Meko gives the purpose as letting everyone work together and learn from each other.